**I'm brand new to RAG and a bit lost. When people hook Claude up to Pinecone, what actually happens, and in what order?**

The Claude Cookbook's Pinecone notebook for retrieval-augmented generation (RAG), published in February 2024 and written in Python, breaks the work into four steps:

1. Embed a dataset with Voyage AI's embedding model, which converts each text into a vector of numbers.
2. Upload those embeddings to a Pinecone index, the place in the vector database where they are stored.
3. Retrieve information from the vector database.
4. Use Claude to answer questions with the information from the database.

Three services share the job in this design. Voyage AI produces the embeddings, Pinecone stores and returns them, and Claude writes the answer in the final step.